Before a quarterly review, Elena, who manages the data platform at a streaming radio service, wants numbers on how her Dagster+ setup is doing. She needs them at several levels, from one asset up to the whole deployment.

The Dagster+ MCP plugin for Claude has four metrics tools, whose names point to assets, asset selections, the deployment and jobs:

```
get_asset_metrics
get_asset_selection_metrics
get_deployment_metrics
get_job_metrics
```

Alongside these, the plugin has `get_deployment_info`, a separate tool from `get_deployment_metrics` despite the similar name. Spotting trends is one of the stated uses of Dagster+ MCP, whose Claude marketplace listing says it gives Claude access to run logs and Insights. Elena adds the plugin to Claude and asks her questions about jobs, assets and the deployment in the conversation.